**The `auth` field of a vault credential**

The `auth` field holds the authentication configuration of a `BetaManagedAgentsCredential`, the object that the Claude API returns for a credential in a Managed Agents vault (beta). It has one of three shapes, and its own `type` value says which. `"mcp_oauth"` gives OAuth details for an MCP (Model Context Protocol) server. `"static_bearer"` gives static bearer token details for an MCP server. `"environment_variable"` gives the details of an environment variable credential, without the secret value.